A code reviewer reads a pull request for a mobile app's Zoom login and sees a random string sent in one request and its hash sent in another. He wants to understand the order of events before approving.

This is PKCE (Proof Key for Code Exchange), used by clients that can't securely store secrets. The zoom-oauth skill in the partner-built Zoom plugin (anthropics/knowledge-work-plugins) describes the sequence. The client first generates a random `code_verifier` and creates `code_challenge = SHA256(verifier)`. It sends the challenge to `/authorize` and receives an authorization code in return. It then sends the `code_verifier` to `/token`. Zoom checks that SHA256(verifier) equals the challenge it received earlier, and it returns the access token after that check. The reviewer should therefore confirm that the hash goes out first, to `/authorize`, and that the original random value goes out second, to `/token`.